Whether a target service account has to belong to a workspace before a federation rule mints a token scoped to it depends on how the rule was enabled. Membership in the default workspace is implicit. No membership is enforced when the rule has nothing but the legacy `workspace_id` binding. The requirement does hold, in the Claude API's beta `BetaFederationRule` object, for rules enabled through `workspace_ids` or `applies_to_all_workspaces`.